A clinic director, Priya, worries that AI tools will finish assignments for her students and leave them with nothing learned. She asks where a supervisor actually gets control. The build-guide skill in the legal-clinic plugin, from Anthropic's claude-for-legal repository, points to the supervisor guide, a per-practice-area file. It describes the guide as the dial that turns student-facing skills from "get the work done" into "teach the student to do the work."

According to the skill, every student-facing skill in the plugin reads the guide before producing output. Intake asks the questions the supervisor wants asked. Drafting skills pick a pedagogy posture, meaning assist, guide or teach. Review gates route the items the supervisor cares about to the supervisor. Cross-plugin checks wrap other plugins' skills in a supervision layer. A supervising attorney authors the guide with `/legal-clinic:build-guide`.